**Self-test: position matters in Claude API requests**

Prompt caching reuses a prompt prefix up to a `cache_control` breakpoint. A mid-conversation system message is a `role: "system"` entry in `messages[]`, accepted without a beta header on supported models and platforms.

**1.** A recipe helper sends the same retrieved cookbook text with a new question on every call. Which content block carries the breakpoint?

*Answer:* The shared block. The question stays unmarked because it differs every time.

```json
"messages": [{"role": "user", "content": [
  {"type": "text", "text": "<shared context>", "cache_control": {"type": "ephemeral"}},
  {"type": "text", "text": "<varying question>"}
]}]
```

This layout suits any large fixed preamble, including few-shot examples and instructions.

**2.** What happens if the marker moves to the question block instead?

*Answer:* The cached prefix then includes text unique to the request. Every call stores a distinct entry, and none of those entries is ever read.

**3.** A user asks Claude Sonnet 5.6, "Scale 350 grams by 2.5. Number only." The application has extra guidance to send. Is a system message directly after that question a good place for it?

*Answer:* No. In that position, after a question asking only for the result of a calculation, the message can make Claude Sonnet 5.6 skip thinking and get the figure wrong. Write the guidance into the user message, before the question.

**4.** An agent on Claude Opus 5.6 pays no attention to a system message sent after tool results. What should the developer change?

*Answer:* Claude Opus 5.6 might ignore such a message unless it names where it came from. Begin the application's own text with something like "This app received the following while you were working."